A travel-planning app uses one agent to assemble itineraries and a helper to research hotels in Lisbon. Later in the conversation the traveler asks which of those hotels are near a metro stop. The developer was about to store the helper's earlier findings in a database and paste them into a new helper's prompt.

That workaround is unnecessary in a multiagent session on Claude Managed Agents (beta). There, a coordinator agent delegates to subagents, and each subagent runs in a thread, which is an isolated event stream holding its own conversation history. Threads are persistent. The coordinator can send a follow-up to a subagent that it called earlier, and that subagent retains its prior turns.

For the metro question, the coordinator can return to the same hotel subagent, which still has its previous research in its history and can continue from it.